**Running threads and Claude Tag configuration changes**

A running thread with Claude Tag, Claude in Slack, keeps the skills, plugins, and custom instructions that it began with. Connections (Claude Tag's own sign-ins to tools) and domain rules behave differently: they apply on every request. A connection added in the middle of a thread works there if you name the service. After any configuration change, test from a new top-level thread.